Which matcher checks a JWT claim in a Claude Platform Workload Identity Federation rule depends on the claim's shape. A number, a boolean, a list, a map or a nested value is tested with a Common Expression Language (CEL) expression in `condition`. A top-level claim that must equal one exact string, such as `ref` equal to `refs/heads/main`, is entered as a name and value pair in the `claims` matcher.